The `for stream.Next()` loop in the Anthropic Go SDK can assemble a complete Claude API message and print its text in the same pass. An empty `anthropic.Message{}` is declared first. Each iteration fetches the event with `stream.Current()`, passes it to `message.Accumulate`, checks that error, and prints the `Text` of any `anthropic.TextDelta`. Once the loop ends, `stream.Err()` is checked. The `stream` value comes from `client.Messages.NewStreaming`.

```go
message := anthropic.Message{}
for stream.Next() {
	event := stream.Current()
	err := message.Accumulate(event)
	if err != nil {
		panic(err)
	}

	switch eventVariant := event.AsAny().(type) {
	case anthropic.ContentBlockDeltaEvent:
		switch deltaVariant := eventVariant.Delta.AsAny().(type) {
		case anthropic.TextDelta:
			print(deltaVariant.Text)
		}
	}
}

if stream.Err() != nil {
	panic(stream.Err())
}
```